A manager jumps from a meeting to a handoff that Claude Fable 5.2 wrote after a long agentic task. The manager is capable but saw none of the tool calls and opened none of the files, which is the usual position of such readers. Telling the model to picture an intelligent, low-context person who may be switching in from other work, and to write generally self-contained messages that need no digging, addresses this. Anthropic supplies that instruction for final reports and handoffs as system prompt text headed `# Communicating clearly`.